Each time users triage security findings or fix issues, there is context about their environment worth keeping so that future false positives can be eliminated; in Semgrep, the feature that learns and stores it is called Memories. Developers also need vulnerability fixes they can understand and merge with confidence. For that, Semgrep offers one-click code fixes with explanatory context under the name Autofix + Remediation guidance. Anthropic's case study lists both among Semgrep's features built on a variety of LLMs, including Claude.